**Q: I've built front ends for years, and design handoff usually means rebuilding from an image. How do I get Claude Design to use my existing components, and what happens at handoff?**

Use this command to pull in your design system:

```
/design-sync
```

With the system pulled in, everything you build in Claude Design starts from your existing components. When a design is ready to become software, you can hand it off to Claude Code. Anthropic says Claude Code continues from your existing work instead of starting over from a screenshot. Anthropic describes these features as making it easier to move between Claude Design and Claude Code while keeping your work synced.